The founder of a studio making a children's learning game asks his outside lawyer what changed recently in the US rules on children's online privacy, and when those changes began to bind.

The lawyer turns to the currency watch in Anthropic's claude-for-legal product-legal plugin, a file tracking law likely to have moved since model training, last verified 2026-05-10. According to it, the COPPA 2025 amendments had a compliance deadline of April 22, 2026. It lists four changes. Biometric identifiers and government IDs now count as "personal information". Third-party disclosure tied to targeted advertising requires separate consent. An information security program is mandatory. Indefinite retention is prohibited. Because the file says it goes stale, the lawyer checks its date and verifies these entries if more than 90 days have passed.